**Spend limit precedence in Claude Enterprise**

Spend limit precedence determines which limit applies to a Claude Enterprise member. An individual limit always overrides a group limit, regardless of which one is higher. Org-wide limits remain the hard ceiling. No limit anywhere means no limit: if a member has no individual limit and none of their groups have one, that member's spend isn't capped.